**Set Up Slack Channel: the one endpoint that reaches workspace setup**

Set Up Slack Channel is alone among Claude Tag API endpoints in being able to set up a Slack workspace, that is, to give it a Claude Tag settings record. This happens on your first request for a channel in a workspace that your organization owns but that isn't set up. Claude's first use in that workspace has the same effect. There is no reverse operation for workspaces, because no endpoint removes one. The Claude Tag API is a beta feature for Claude Enterprise organizations only.